`subagents` and `workflows` are two settings under the `multiagent_20261001` type in Claude Managed Agents (beta), a type that Amazon Bedrock lacks. The first governs delegating tasks to other agents, and the second governs agent-written programs that run many agents in the background. Both start out enabled. Each one also holds a separate `inline_agents` setting, which defaults to enabled too and covers agents that the session's agent or a workflow defines itself.

```json
{
  "multiagent": { "type": "multiagent_20261001" }
}
```